**What is `x-should-retry`, and should my gateway set it, strip it, or ignore it for Claude Code traffic?**

Relay it. `x-should-retry` is a response header from the upstream provider, and a gateway in front of Claude Code should pass the upstream's value along without changing it. A value of `true` marks the failed response as retryable, while `false` marks it as not retryable.

The header doesn't settle the question alone. Claude Code treats it as one input among others when it decides whether to retry a failed request. Stripping the header takes that input away, and overwriting it replaces the upstream's judgment with your gateway's.